Access Transparency, rather than the cloud KMS audit log, supplies the per-access record for an organization that uses customer-managed encryption keys (CMEK). The reason is caching: keys are held in cache for short periods during operation, so one read of encrypted content by an Anthropic employee does not necessarily cause a distinct decryption entry in the key management service (KMS) log. Each human view of covered content does produce an `anthropic_access` event in the Compliance API Activity Feed.